# Briefing: Anthropic's Notes from the Field series

Notes from the Field is a series in Claude Resources on claude.com, the area of the site that is organized into articles, guides, webinars and videos. In it, Anthropic's forward deployed engineers share best practices drawn from real customer deployments.

The series has a practical aim. These engineers have learned things while getting Claude into production, and each post converts those lessons into steps that the reader's own team can follow.

## Where the series begins

The collection page marks one post as "Start here": "How Anthropic's engineers turn ideas into AI agents." It describes the process that the forward deployed engineers use to take agents through use case intake, design, evals and sign-off, and then into production in large enterprises.

## Dated articles in the collection

- **Sep 23, 2026:** "How to prepare for AI-driven code modernization projects," labeled Claude Code, explains how to organize AI-driven modernization projects for critical systems and regulated enterprises.
- **Oct 22, 2026:** "Building agents: When to fold subagents into your main agent loop," labeled Claude Platform, covers when and how to migrate to fewer subagents. Anthropic says that, for agents built in Claude Platform, favoring progressively disclosed context and tools over subagents can improve quality while reducing cost and latency.
- **Nov 13, 2026:** "Building always-on agents," also labeled Claude Platform, is a guide to always-on agents, which run indefinitely and decide how and when to act across many sessions. It walks through their core primitives and how those fit together.